A finance lead at a logistics startup asks whether an unattended agent could run up a large bill overnight. She wants a hard ceiling of five dollars and assumes that it would cover the whole month.

In the Anthropic Terraform provider, the `anthropic_beta_deployment` resource, which defines a configured instance of an agent, has an optional `budget` argument. It is an enforced spend ceiling that is stamped onto each session created from the deployment, copied at the moment the session is created. The amount is in cents, so "500" is $5.

Her monthly assumption does not hold. A budget applies per session, not across runs, so each new session gets its own $5 ceiling rather than drawing on a shared total. If `budget` is omitted, sessions have no spend cap of their own. Setting it also requires the agent's model to have a public list price.